# Decision guide: when research runs thin in `/ip-clause-review`

The `/ip-clause-review` skill (ip-legal plugin, Anthropic's claude-for-legal repository) sometimes needs a rule that depends on jurisdiction. Moral rights are one case: the skill says EU member states, Canada and much of the civil-law world recognize rights of paternity and integrity that may not be fully assignable or waivable, whereas US recognition is narrow (VARA, for visual art). Implied licenses are another: common-law jurisdictions may read one in where the written grant is silent, and civil-law jurisdictions tend not to.

**If the configured legal research tool answers the question,** the citation is tagged `[Westlaw]`, `[statute / regulator site]` or with the MCP tool name.

**If it returns few or no results,** the "No silent supplement" rule applies. Claude is instructed to report what was found and stop, and not to draw on web search or model knowledge without asking. The lawyer then picks among four paths:

| Option | What it means |
|---|---|
| Broaden the search query | The search is retried with wider terms. |
| Try a different research tool | The question goes to another tool. |
| Search the web | Results are tagged `[web search — verify]` and should be checked against a primary source before anyone relies on them. |
| Flag as unverified and stop | The point is marked unverified. |

The rule leaves the decision to accept lower-confidence sources with a lawyer.

**If a citation is recalled from training data,** it is tagged `[model knowledge — verify]`. One taken from the counterparty draft or house files is tagged `[user provided]`.

**If checking time is limited,** start with citations tagged `verify`, since they carry higher fabrication risk. No tag is ever stripped or collapsed.